**Q: I'm new to Zoom development. I assume I have to get Marketplace credentials before I can run any Probe SDK tests, right?**

Not for the core diagnostics. The Probe SDK preflight runbook in the partner-built Zoom plugin, part of Anthropic's knowledge-work-plugins repository, states that core Probe SDK diagnostics require no Zoom Marketplace credentials.

The input you do need is device IDs. According to the runbook, they're required for explicit audio input, audio output and camera diagnostics. Its lifecycle order puts `requestMediaDevicePermission()` and `requestMediaDevices()` ahead of `diagnoseAudio(...)` and `diagnoseVideo(...)`, so permission and the device list come before the audio and video tests.